**Q: I've been reading the ledger from a long math-proof siege run and the same claim shows up more than once with different statuses. When does the judge add a line, and which one should I believe?**

A: Believe the newest one: in the `/math-proof:siege` skill, the newest line for a claim supersedes older ones. The ledger is a numbered record of claims marked PROVED, REFUTED or OPEN, and it only grows by appending. The plan brief tells the judge, the sub-agent that plans each round, to append lines in three cases. It adds a line for every load-bearing claim that the round settled or opened, a new line for any claim whose status changed, and a RETRACT line for anything now known to be wrong.